**Q: I'm a bit nosy about config files. When I flip auto-update for a marketplace inside `/plugin`, where does Claude Code save that choice?**

The auto-update toggle under `/plugin` **Marketplaces** writes an `autoUpdate` value to that marketplace's entry in `known_marketplaces.json`, the per-user file under `~/.claude/plugins/` where Claude Code records each marketplace it has fetched. It can write to a second place too: when your user, project, or local settings declare the same marketplace under `extraKnownMarketplaces`, the toggle also writes `autoUpdate` there. The second write matters because Claude Code reads `autoUpdate` from the `extraKnownMarketplaces` entry before it looks at `known_marketplaces.json`.